**How do we leave the Enterprise Admin Console?**

*I'm new to managing Claude Desktop. My predecessor put our devices on the Enterprise Admin Console, and management wants them off it. What are my options?*

You move devices off the console by deploying a managed profile, and there are two kinds to choose from. For MDM or bootstrap server delivery, deploy your earlier profile with `deploymentMode` set to `3p` and `disableDeploymentModeChooser` set to `true`. For standard Claude Desktop, deploy a profile of standard Claude Desktop keys that sets `forceLoginOrgUUID` to the ID of the organization your users move to. Afterward, keep a key that restricts the deployment mode (or `forceLoginOrgUUID` for standard Claude Desktop) in the profile. On Claude Desktop 2.37337.0 or later, a device without it returns to the console's configuration at its next launch.